Kodif, a customer support automation platform using Claude in Amazon Bedrock, found that Claude's handling of brand voice set it apart beyond accuracy. Anthropic's case study, which names Claude 3.5 Sonnet as the model Kodif's CEO praised, describes Claude understanding and maintaining a brand's voice through customizable personas. Companies are not limited to simple presets like "friendly" or "supportive." They can provide detailed brand instructions so that communication with customers stays consistent.